**Accruing unpaid wages, benefits and payroll taxes**

Days worked but not yet paid at period end call for a salary accrual, and Anthropic's finance plugin books it along with benefits such as health, retirement contributions and paid time off (PTO), plus employer payroll taxes. Bonuses are included only where applicable under the plan's terms. Accrued payroll, accrued benefits and accrued payroll taxes are credited against debits to salary, benefits and payroll tax expense. The plugin's `journal-entry` skill names this type `payroll`.